Background commands started by subagents in Claude Code had a one-hour time limit until version 2.1.260 removed it. They now run until they exit or are stopped, matching the main session. In the same release, the self-hosted runner's `--kill-session-after-min` changed how it treats a session that is only waiting on its user. It releases such a session, which is paused and resumable on the next message, instead of killing it and reporting a failure.